`new Vertex\Client(...)` is not a usable way to create the Google Vertex AI client in the Anthropic PHP SDK, since that class keeps its constructor private. The static `fromEnvironment` method does the job, and it depends on the `google/auth` package:

```bash
composer require google/auth
```

```php
use Anthropic\Vertex;

$client = Vertex\Client::fromEnvironment(
    region: 'global',
    projectId: 'my-project-id',
);
```

The result is a client for calling Claude on Vertex AI.